**Finish setup in the Verification Portal on Claude Platform**

**Finish setup** is one of the setup buttons that the Verification Portal (portal.anthropic.com) can show to a company approved for Enterprise Frontier Safeguards (EFS, beta) on Claude Platform. To reach it, open **Enterprise Frontier Safeguards** under **Programs**. Clicking it, or whichever setup button appears, starts prompts that ask how each organization is used and whether that organization processes PHI (protected health information).